**Q: I put my agent's instructions in `description`, and a teammate says that's the wrong place. Where do they belong, and where can I attach my own tags?**

Your teammate is right. In a Create Agent request (`POST /v1/agents`, Claude API Managed Agents beta, header `anthropic-beta: managed-agents-2026-04-01`), the instructions go in `system`, which holds the agent's system prompt as a string. The `name` and `description` fields label the agent. Your own key-value pairs go in `metadata`.

```json
{
  "model": "claude-opus-5-5",
  "name": "My First Agent",
  "description": "A general-purpose starter agent.",
  "metadata": {"foo": "bar"},
  "system": "You are a general-purpose agent that can research, write code, run commands, and use connected tools to complete the user's task end to end."
}
```